**Which saving to try first**

Sofia's travel-planning assistant holds long back-and-forth conversations over the Claude API, and its costs have outgrown her startup's budget. Her first instinct is to switch to a smaller model, though she worries that the itineraries will get worse.

Prompt caching is the better opening move. It lets Claude reuse an already-processed prompt prefix, such as the system prompt and tool schemas, instead of reprocessing it at full price. The Claude Cookbook guide "Cost Optimization on the Claude API" (August 9, 2026) calls it the lever usually pulled first, for two reasons: it saves a lot in multi-turn conversations, and it does not come at the expense of output quality. Model selection sits last on that guide's checklist because it directly constrains the product's intelligence.

After measuring a baseline, Sofia adds `cache_control={"type": "ephemeral"}` to her Python SDK requests and keeps the prefix unchanged between calls so that it gets reused.